Saving a new agent configuration in the Claude Managed Agents beta is CreateAgent, `POST /v1/agents`. Seeing which agents exist is ListAgents, `GET /v1/agents`, and reading one agent's details is GetAgent, `GET /v1/agents/{agent_id}`. To change the configuration, call UpdateAgent at `POST /v1/agents/{agent_id}`; to see its versions, call ListAgentVersions at `GET /v1/agents/{agent_id}/versions`. Deleting an agent is not possible, so taking one out of use means `POST /v1/agents/{agent_id}/archive`, the ArchiveAgent operation.